**Q: I heard Anthropic's models turned up serious bugs in OpenBSD and Firefox that people had missed for years. Is that right?**

Yes, according to Anthropic Deputy CISO Jason Clinton. His article "Zero risk isn't the job: a CISO's guide to agentic AI" says frontier models like Claude Mythos Preview and Claude Mythos 5 were already finding serious vulnerabilities that years of human review had missed. He names three places among those where such vulnerabilities turned up: OpenBSD, the Linux Kernel and Mozilla Firefox. Clinton raises these findings while discussing the external risk from AI, where he says the time between a vulnerability existing and a working exploit is collapsing.